What tells an agent in Claude Managed Agents that the moment has come to launch many agents in phases in the background? With dynamic workflows enabled through `multiagent: {type: "multiagent_20261001", workflows: {type: "enabled"}}`, the developer states the circumstances in words. The place for that statement is a line in the agent's system prompt, which is the top-level `system` field on `POST /v1/agents`.